**I juggle several git worktrees of one repo. Last time I tried `--resume` on a Claude Code session from another worktree, all I got was a `cd` command. Do I still have to change directories first?**

No. Claude Code 2.1.94, released April 7, 2026, improved `--resume` so that it resumes sessions from other worktrees of the same repository directly, where it had previously printed a `cd` command. The improvement was described for worktrees that belong to the same repo as your current one. If you still get the `cd` output in that situation, run `claude --version` and see whether your installation predates 2.1.94.